**Briefing: Usage Figures Anthropic Reported for QuickBooks in Claude**

**Occasion.** On December 8, 2026, Anthropic launched the QuickBooks in Claude plugin and the Intuit Accountant Suite plugin. It built the pair in partnership with Intuit, for small business owners and for the accountants who serve them. The announcement gave four usage figures, all of them Anthropic's as of that date.

**Reach.** More than 85,000 businesses had used QuickBooks in Claude. Anthropic attributed that number to organic discovery alone.

**Return use.** Of those businesses, 80% were repeat users.

**Work completed.** Customers had finished more than 120,000 reconciliations. A reconciliation is the monthly task of matching a business's books to its bank activity, and Anthropic described it as a task that depends on accuracy.

**Early setup.** The share of customers connecting a bank account in their first week was 62%. This figure covers a narrower group than the others: customers who are new to QuickBooks and who start in Claude.

**Reading the numbers.** Each figure measures something different. The 85,000 counts businesses, and the 80% is a share of those businesses. The 120,000 counts completed reconciliations. The 62% is a share of new QuickBooks customers who began in Claude. Both counts were given as lower bounds, with the words "more than."